Dimitri, a QA engineer for a hotel-reservation app, knows some tests fail only now and then, but not how many. He reruns the suite by hand, jots names on a notepad, and never knows when he has seen them all.

Claude Code offers dynamic workflows for this: scripts that Claude writes and a background runtime executes, coordinating many subagents. One common shape hunts for issues in rounds and ends when fresh rounds reveal nothing that wasn't already found. That gives Dimitri the stopping rule he lacks. His prompt:

```text
use a workflow to find flaky tests in this repo: run the suite repeatedly, record which tests fail intermittently, and stop once two rounds in a row find nothing new
```

Claude turns that sentence into the script, so he writes no JavaScript. The feature is included in all paid plans and with Anthropic API access; Pro subscribers enable it through the Dynamic workflows row in `/config`.